**Q: I point Claude Code at a model it doesn't recognize, and long answers used to hit a ceiling. Has anything improved there?**

Yes. Claude Code 2.1.327 improved long replies on unrecognized models. When a reply on such a model is cut at 32,000 output tokens, it now continues with a limit of 128,000. Two numbers are in play: 32,000 output tokens is the point where the reply gets cut, and 128,000 is the limit that applies to the continuation. The improvement is stated for unrecognized models, meaning ones that Claude Code does not recognize, so it matches the setup you describe once you are on 2.1.327.